`terraform import` is supported for `anthropic_beta_environment`, the Environment resource of the Anthropic Terraform provider. The command takes the resource address followed by the ID of an existing environment:

```shell
terraform import anthropic_beta_environment.example_beta_environment '<environment_id>'
```

Here `example_beta_environment` is the example resource name from the provider's documentation, and `<environment_id>` is a placeholder for the environment's identifier, which has the form 'env_...'.